**Glossary of Claude vision terms**

These terms come up when sending images to Claude through the Messages API or through Anthropic's interfaces.

**Image content block.** An entry with `"type": "image"` in the `content` list of a `user` message, alongside any `text` blocks. It holds a `source` object.

**Source.** The object that says where the picture comes from. Its own `type` takes one of three values: `"base64"`, `"url"` or `"file"`.

**Base64 source.** The encoded image travels inside the request body, written as `{"type": "base64", "media_type": ..., "data": ...}`. Amazon Bedrock and Claude Models on Google Cloud (Google managed) accept this form and no other.

**URL source.** A reference to an image hosted online, written as `{"type": "url", "url": ...}`. It does not work on the two base64-only platforms named above.

**File source.** A reference to an earlier Files API upload, written as `{"type": "file", "file_id": ...}`. Amazon Bedrock and Claude Models on Google Cloud (Google managed) do not offer it either.

**Files API and `file_id`.** The Files API stores an uploaded image and returns an identifier, the `file_id`. Later messages cite that identifier instead of carrying base64 data, a pattern summarized as "upload once, reference many times." It suits images that are used repeatedly and cases where encoding overhead should be avoided.

**Playground.** A tool in the Claude Console, at platform.claude.com/playground, where images can be added directly to any **User** message block without writing a request.

**claude.ai upload.** The chat-based route to vision. An image is uploaded like a file, or dragged and dropped into the chat window.